Anthropic's product-management plugin includes a skill named write-spec, which drafts feature specs and product requirements documents. Two of its tips concern the wording of acceptance criteria, the statements of expected outcome attached to each requirement. First, a criterion should be specific about the expected behavior, not the implementation. Second, each criterion should be independently testable, so that it can be checked on its own.